A developer writing a lesson-plan generator for teachers begins his TypeScript code by trying to start a session straight away. He gets stuck at the `agent` field because he has nothing to put in it.

In Claude Managed Agents, a session needs an agent that already exists, which makes `client.beta.agents.create()` the required first step. Once he has the returned `agent` object and an `environment`, the session can reference the agent in either of two ways.

The first passes the bare ID:

```typescript
const session = await client.beta.sessions.create({
  agent: agent.id,
  environment_id: environment.id,
});
```

The second passes an object that also names a version, since agents are versioned:

```typescript
const session = await client.beta.sessions.create({
  agent: { type: "agent", id: agent.id, version: agent.version },
  environment_id: environment.id,
});
```

Both `agent.id` and `agent.version` come from the result of the create call.